**How do MCP servers and tools show up on an agent in the archive response?**

They are two separate arrays in the sample 200 response of the beta Archive Agent endpoint for Managed Agents (`POST /v1/agents/{agent_id}/archive` in the Claude API):

```json
"mcp_servers": [
  {
    "name": "example-mcp",
    "type": "url",
    "url": "https://example-server.modelcontextprotocol.io/sse"
  }
],
"tools": [
  {
    "configs": [],
    "default_config": {
      "enabled": true,
      "permission_policy": {"type": "always_ask"}
    },
    "type": "agent_toolset_20260401"
  }
]
```

The MCP (Model Context Protocol) server entry carries a `name`, the `type` value `url` and the server's `url`. The tools entry has the type `agent_toolset_20260401`, a `configs` array that is empty in this sample, and a `default_config` where `enabled` is `true` and the `permission_policy` type is `always_ask`.